While working on tool handling in the Anthropic SDK for Python, Ingrid sees that a tool call's arguments can include entries her data model never listed. Her instinct is to strip them out for tidiness, and a colleague reviewing nearby code is about to complain that such extras survive parsing.

The repository's own rules in `REVIEW.md` of anthropics/anthropic-sdk-python answer both of them. On the list to report as Important is "Code that drops keys a model does not declare from tool input Claude wrote", which describes Ingrid's cleanup. On the list not to report is "Keys a parsed model does not declare, which stay on the parsed object", which describes the colleague's complaint.

The two items point the same way. Ingrid leaves the undeclared keys in the tool input, and her colleague drops the comment.